# How to Send Claude Code Hook Telemetry to Your Own Collector

After delivering `hooks` from the Enterprise Admin Console, you can run `/status` in Claude Code, but it reports on one computer only. Your own OpenTelemetry collector gives a view of every computer that sends telemetry.

1. In the console, open the **Telemetry & updates** page and fill in **OTLP endpoint**.
2. On the **Claude Code** page, add this `env` entry to the JSON, beside `hooks`. It puts the computer's name in the data. Claude Code doesn't send that name to Anthropic.

```json
{
  "env": {
    "OTEL_RESOURCE_INCLUDE_HOST": "1"
  }
}
```

3. Learn the shape of the log records. The body holds the event's full name, such as `claude_code.hook_registered`, and the `event.name` attribute holds the same name without `claude_code.`. Every record has `session.id`, `process.owner`, and `enduser.id`, the last only when **End-user attribution** isn't off. The record's resource has `host.name`, plus the Claude Code version as `service.version`.
4. Confirm that the settings arrived. A `claude_code.managed_settings_resolved` event shows that Claude Code received your console settings when `managed_settings.trigger` is `startup` and `managed_settings.sources` includes `remote`.
5. List the computers that loaded the hook. Claude Code sends one `claude_code.hook_registered` event for each hook. Keep those whose `hook_source` is `policySettings` and whose `hook_event` is your hook's event, then collect their `host.name` values.

The list in step 5 has a limit. The event gives the hook's event and `hook_type` but not its program, and a hook from the computer's own managed settings also reports `policySettings`. Claude Code versions before 2.1.336 ignore console hooks and leave out `host.name`.